**I thought anything typed into a Claude artifact disappears when you close it, or gets wiped when Claude edits the page. Is that right?**

Not if you set it up to save. A custom artifact, an interactive page that Claude builds for your request, can save what people enter. To turn that on, tell Claude what the artifact should keep. Saved entries are still there the next time anyone opens the artifact, and they remain even after Claude changes it. This is what lets a team work together in one tracker or form. Two limits apply: saving entries needs a paid plan, and each artifact has a storage limit, which the Help Center lists.